`$ARGUMENTS` is the placeholder that the `/research` slash command uses for its topic in the research-agent demo of Anthropic's claude-agent-sdk-demos repository. It stands for the topic supplied with the command. In the command file, `research-agent/.claude/commands/research.md`, it appears in the first line of the prompt, directly after the YAML frontmatter:

```
Research the following topic thoroughly: $ARGUMENTS
```

The research strategy and quality standards come after this line.